In TypeScript, a browser call that comes after a failed one needs an error answer built by hand when no tool runner is in use. With the beta browser toolset of the Anthropic TypeScript SDK, the loop checks a boolean `failed` for each `call`, adds an object literal to its `results` array, and moves on:

```typescript
if (failed) {
  results.push({
    type: "tool_result",
    tool_use_id: call.id,
    toolset_name: call.toolset_name,
    content: NOT_EXECUTED,
    is_error: true
  });
  continue;
}
```

The constant `NOT_EXECUTED` holds the required wording, "Not executed: an earlier action in this turn failed."